**What does Claude Code actually do when it runs a "dynamic workflow"? Is it just calling subagents one after another?**

No. Dynamic workflows are a Claude Code feature for tasks that need more agents than a single conversation can coordinate. With turn-by-turn orchestration, Claude decides the next step each turn inside the conversation. In a dynamic workflow, Claude writes a JavaScript orchestration script for the task and hands it to the Workflow tool. The Workflow tool's runtime then executes that script in the background. Fact-checking a draft investor update is a typical case: it has many independent claims to judge and verify, more than one context window comfortably holds. The feature needs Claude Code CLI v2.1.154 or later.